**If a cold email has the prospect's name and company filled in, it counts as personalized under the outreach-composer skill's rules, right?**

No. The Slop Test, the draft-screening reference file of the outreach-composer skill in Anthropic's small-business plugin, asks in its second fast check whether a message could go to a different company with two words changed. If it could, the file classes it as a template with a merge field, not personalization. A message in which only the name and company differ from one recipient to the next fails that check. The file adds that the prospect has already received forty such messages this month.